A student affairs coordinator receives an email from a sophomore who wants to start an AI group on campus and says Anthropic would back it. Before she books any rooms, the coordinator wants to know what this arrangement is and who stands behind it.

The sophomore is describing Claude Campus Ambassadors, Anthropic's program in which students lead student-driven AI initiatives on their own campuses with Anthropic's support. It is an official program: Anthropic runs it, and an external agency provides programmatic support. That division answers the coordinator's question about who is responsible. The students do the leading, whether that means a club, discussion groups or research workshops, depending on their level of study. The coordinator should also tell the sophomore that the program is closed for Fall 2026.